Menu-digitizing software sold to restaurant chains has to run on whichever cloud each customer uses. Its developer passes Claude a link to each PDF menu and needs to know where that approach carries over.

Claude's PDF support is stable on the Claude API, Claude Platform on AWS, and Claude Models on Google Cloud (Anthropic managed). It is also stable on Amazon Bedrock, Amazon Bedrock (bedrock-runtime), and Claude Models on Google Cloud (Google managed), but those three accept base64 sources only. URL and Files API `file_id` sources aren't options there.

For customers on those three platforms, the software must fetch the menu itself, base64-encode the bytes, and place them in the `document` content block:

```python
{"type": "document", "source": {
    "type": "base64",
    "media_type": "application/pdf",
    "data": pdf_data,
}}
```

The two Google Cloud offerings differ on this point, so the developer should confirm which one each customer has.